The Omnicasa plugin for Claude includes three skills, named `daily-briefing`, `listing-texts` and `omnicasa-basics`. The first gives a real estate agent an overview of the agenda and of due and overdue tasks. The second writes, rewrites or translates property ad texts and descriptions. The third holds house rules for working in Omnicasa, a real estate CRM, with the omnicasa tools.